Three departments at Lena's game studio want different things from their Windows workstations. The tools team wants every remote machine reached with the PC's own `ssh` program, the audio team wants Claude's own connection method everywhere, and the art team wants only newly added machines to change.

The `sshTransport` key in Claude Desktop selects the SSH client for SSH remote sessions on Windows devices, and it covers all three wishes:

* Leave the key unset to use OpenSSH for new hosts and new PCs. This default applies from Claude Desktop 4.16336.0, and earlier versions default to the built-in client.
* Set it to `system-openssh` to use OpenSSH for every host.
* Set it to `builtin` to use the built-in client for every host.

With `builtin`, Lena removes any `sshClientPath` that starts with `%LOCALAPPDATA%\`, or SSH connections fail. For the other choices, she checks the OpenSSH client requirements.